**The revert rule for train and test results**

The revert rule in `/claude-api hillclimb` covers two outcomes when a change to a Claude-powered app is evaluated. Train cases are the ones the analyzer reads while looking for fixes, and test cases supply the number that matters at the end.

- **Train rose, test did not:** the change overfit to the cases the analyzer read. Revert it and try a different angle next round.
- **Train regressed too:** revert before the next round starts, so that later changes are not stacked on a bad one.